The Activity Feed of the Compliance API, which records organization events such as chat creation and administrative actions, returns its activities in a defined order. The newest activity comes first. If two or more activities share the same `created_at` value, the activity ID breaks the tie and decides their position relative to one another.